Asked for the top customers of a coffee wholesaler, an agent on `claude-opus-5-6` returns no ranking, only an unfinished-looking response. The developer suspects a crash.

It is a normal pause in programmatic tool calling on the Claude API. Claude's code, running under the `code_execution_20260120` tool, called his database tool and is waiting for the result:

```json
{
  "role": "assistant",
  "content": [
    {
      "type": "server_tool_use",
      "id": "srvtoolu_abc123",
      "name": "code_execution",
      "input": {
        "code": "import json\n\nrows = json.loads(await query_database({'sql': '<sql>'}))"
      }
    },
    {
      "type": "tool_use",
      "id": "toolu_def456",
      "name": "query_database",
      "input": { "sql": "<sql>" },
      "caller": {
        "type": "code_execution_20260120",
        "tool_id": "srvtoolu_abc123"
      }
    }
  ],
  "container": {
    "id": "container_xyz789",
    "expires_at": "2026-01-20T14:30:00Z"
  },
  "stop_reason": "tool_use"
}
```

The `server_tool_use` block holds the script in `input.code`. The `tool_use` block is the call he must run, and its `caller.tool_id` points back to the script's block. He returns a `tool_result` along with the container ID and the same tools, and the code resumes.